On Daytona, Modal and Vercel, the claude-quickstarts self-hosted sandboxes examples for Claude Managed Agents keep the environment key out of the sandbox, but the `cloudflare-containers/` example cannot: the key still has to go into its container. For that reason it rejects every work item by default, and its README explains when accepting the trade is reasonable. Work only proceeds after the developer sets:

```
ALLOW_ENVIRONMENT_KEY_IN_SANDBOX
```